An airline-simulator game ships a long, unchanging aircraft handbook in each prompt to Claude Sonnet 4.6 and relies on the Claude API's prompt cache to reuse it. The developer plans to change only how Claude reasons, leaving the handbook untouched, and assumes the cached copy will carry over.

It won't on the first call. Thinking settings count as part of the cached prompt. Moving from extended thinking (a fixed budget, deprecated on this model) to adaptive thinking alters those settings:

```python
# Before
thinking={"type": "enabled", "budget_tokens": 10000},

# After
thinking={"type": "adaptive"},
output_config={"effort": "high"},
```

The first request sent with the new Python SDK arguments therefore misses the cache even though its text is identical. The developer can treat that miss as an expected effect of the migration. Rolling back to the budget on Claude Sonnet 4.6 also makes the next request miss.